**I keep seeing "ZPA" in Zoom's device endpoints. What is it, and which OAuth scopes do those endpoints list?**

ZPA stands for Zoom Phone Appliance. The granular OAuth scopes reference in the Zoom plugin for Claude, a partner-built plugin in Anthropic's knowledge-work-plugins repository, puts these endpoints under the `device` prefix:

- `device:write:zpa_os_app`: upgrade ZPA firmware or app
- `device:read:list_zpa_versions`: get ZPA version info
- `device:write:zpa_device`: assign a device to a user or common area
- `device:delete:zpa_device`: delete a ZPA device by vendor and MAC address
- `device:read:user_setting`: get Zoom Phone Appliance settings by user ID

Those names are stems. Each is listed only with an `:admin` or `:master` suffix attached, as in `device:write:zpa_os_app:admin` and `device:write:zpa_os_app:master`, and never in a bare form.